An inventor holding several patents wants to add a feature to Claude for Legal and fears he would be opening his whole portfolio. Section 3, Grant of Patent License, of the project's Individual Contributor License Agreement v2.2 is narrower than that. He grants Anthropic, PBC and recipients of software it distributes a perpetual, worldwide, non-exclusive, no-charge, royalty-free patent license, irrevocable except as stated in that section, to make, have made, use, offer to sell, sell, import, and otherwise transfer the Work, meaning the products Anthropic owns or manages. The license applies only to patent claims licensable by him that are necessarily infringed by his Contribution alone or by its combination with the Work to which it was submitted. Claims outside that description are not licensed.